**Typo in a project's tag, and the key it belongs to is archived. Can I correct it through the Claude Admin API?**

You can take the value off, but you can't replace it. Once a project tag key is archived, the one change the Admin API still accepts for it is removing its value from a project. Giving the project a new value for that key is disallowed, and so is adding values to the key's list.

If the corrected value matters, ask an organization owner to restore the tag key on the claude.ai tags page (https://claude.ai/admin-settings/tags), since the API can't restore it. Project tags in the Admin API are a beta feature.